**Permission-first design in Claude Code**

Permission-first design is the security approach of Claude Code, Anthropic's AI coding agent. It means that file edits, shell commands and external calls are gated by the user's approval. For shell commands, OS-level sandboxing is available as an optional extra. File reads inside the working directory do not prompt. The user can also adjust how often Claude asks by switching permission modes: in `acceptEdits` mode, file edits and common filesystem commands go through without a prompt, while other shell commands are still checked.